The Webinar Participants Report is a Zoom REST API report documented in the Reports reference of the partner-built Zoom plugin for Claude, found in the GitHub repository anthropics/knowledge-work-plugins. The reference gives this request for retrieving it:

```bash
GET /report/webinars/{webinarId}/participants
```

The `{webinarId}` segment is a placeholder that the caller replaces with the ID of the webinar. It is the only webinar endpoint in that Reports reference.